**Running a hiring-manager intake in a set order**

When a manager opens a position and wants the intake questions asked in sequence, with the answers turned into a complete role specification, Claude Cowork has a skill built for that job. Both the question order and the step of writing to a spec template are already part of it. It ships in the Human Resources plugin under the name `/recruiting-pipeline`.